# How to add Vercel to Claude Tag

These steps are for an admin who manages Claude Tag in Organization settings. In Claude Tag, people address Claude as `@Claude` in channel threads, and a connector gives Claude access to an outside service, in this case Vercel.

**1. Create the token in Vercel.** Use a dedicated team member seat, and scope the access token to the team rather than to your personal account. Vercel's guide to creating the token is at https://vercel.com/kb/guide/how-do-i-use-a-vercel-api-access-token.

**2. Open the connect form.** Go to **Organization settings > Claude Tag > Claude's connectors**, click **Add**, and select **Vercel**.

**3. Fill in the two fields.**

| Field | Value |
| :- | :- |
| Claude's access token | The access token from Vercel |
| Allowed websites | `api.vercel.com` (preset) |

**4. Decide on reach before saving.** When you add the first credential for a service from the **Claude's connectors** tab, it is on in every workspace and channel the moment it is saved. If Vercel should be available in fewer places, review where a new connector applies now, while the form is still unsaved.

**5. Save.** Click **Connect**.

**6. Check the result.** Pick a channel where the connector is on, start a new thread, and send:

```text
@Claude what can you access from this channel?
```

Once the connector is live, Vercel is one of the entries in the list that Claude returns.